The retry path of `download_cli.py` in the claude-agent-sdk-python repository really sleeps, even in a stubbed test. It waits for a jitter of up to 5s, then 2s + 4s. The repository's verify skill notes that a full three-attempt run takes about 10 seconds, and it advises budgeting for that time rather than assuming the script has hung.